Dmitri's tool for a clinic's scheduling system works when callers ask for JSON, but every request for the readable text version comes back as an error. He had recently declared the exact shape of the tool's results.

That declaration is an `outputSchema`, and it is the cause. In v2 of the MCP TypeScript SDK, once a tool declares an `outputSchema`, each successful result has to include `structuredContent` matching it. When a result lacks that, the SDK replaces it with an output validation error. A Markdown-mode result, which by the guide's pattern contains only Markdown text, fails this check.

The mcp-builder skill's SDK v2 guide in the anthropics/skills repository therefore advises declaring `outputSchema` only on tools whose output is always JSON. Dmitri can either remove the schema from his two-format tool or make that tool return JSON every time.